**Q: Picked `Move to background and exit` in Claude Code mid-workflow. Checked later, no progress. What now?**

Open the background session and ask Claude there to relaunch the workflow. The same advice applies if you backgrounded the session yourself: when a dynamic workflow run (Claude Code's script-driven orchestration of many subagents) hasn't continued by the time you check, a relaunch is what restarts it.

There may be an approval step. Depending on your permission mode, Claude Code asks you to approve the relaunch before it goes ahead. Look at agent view: if the session is listed under `Needs input`, attach to it and answer the approval prompt.